**What the files under `~/.claude/plugins/store/` hold**

The directory `~/.claude/plugins/store/` is where a Claude Code mod's saved data ends up, in a JSON file belonging to that plugin. The data is organized as keys and values, and any JSON value can be saved, such as a number or a list. In the mod's JavaScript, this file is reached through `$.store`: `$.store.set(key, value)` writes, and `$.store.get(key)` resolves to the value or `undefined`.

```javascript
const count = (await $.store.get('count')) ?? 0
await $.store.set('count', count + 1)
```

The `?? 0` covers the `undefined` result.